During code review, a QA engineer spots what looks like a typo in a teammate's Zoom Contact Center configuration. The permission for fetching every agent status ends in "statues", and she is about to change it to "statuses".

Her teammate had copied the string from `skills/oauth/references/granular-scopes.md` in the partner-built Zoom plugin, part of Anthropic's knowledge-work-plugins repository. That file maps Zoom API endpoints to granular OAuth scopes, the permission strings each endpoint requires. For the "List system statuses" endpoint in the Agent Statuses group, it gives:

```
contact_center:read:list_system_statues:admin
```

The resource is spelled `list_system_statues`, with "statues" and not "statuses". The configuration therefore matches the reference exactly, and her correction would produce a string that the file does not list. The get, create, update and delete endpoints for a single status use the resource `system_status`.